**How to plan a refactor in Claude Code before any work starts**

These steps use the Claude Code CLI to get a proposal first and keep the conversation available afterward.

1. **Start in the right directory.** A Claude Code session is a conversation tied to your current directory, and it has its own independent context window. Open the terminal in the project you want to refactor.

2. **Switch to plan mode.** Press `Shift+Tab` to cycle the permission mode, which is the session's baseline approval behavior, until you reach `plan`. If you work in VS Code, Desktop or claude.ai, pick it from the mode selector.

3. **Describe the refactor.** In plan mode Claude researches and proposes changes. It can read files, search and run exploration commands, and it shows you a plan to approve before it begins the work.

4. **Come back later if needed.** To resume the session, run:

   ```bash
   claude -c
   ```

5. **Try an alternative approach.** The `--fork-session` flag forks a session: the history carries over under a new session ID. Sessions can also run in parallel across terminals, so two approaches can proceed side by side.

6. **Move on to unrelated work.** Typing `/clear` begins a new session. The planning conversation is not deleted. It stays stored, and `/resume` brings it back.

Claude Code keeps each session's transcript under `~/.claude/projects/`, which is where to look for the stored record of the planning conversation.